**Decision guide: matching a need to a Claude tool or technique (July 2024)**

The pairings below come from reference answers in the evaluation set of the Claude Cookbook guide "Retrieval augmented generation", published July 2, 2024 and written for Claude 3-era models. They describe the options as they stood then.

| Need | Option |
|---|---|
| Experiment with Claude | claude.ai or Anthropic's web Console |
| Learn to use Claude interactively | The Claude Cookbooks, or the Developer Console and its prompt generator tool |
| Steer what the response looks like | Pre-fill content in an `assistant` message |
| Get a short response | Set `max_tokens` |
| Cut errors on a complex task | Chain prompts |
| Build an eval set | Many test cases with automated grading |

Trying Claude out and learning it had separate answers. Experimentation was available through claude.ai and the web Console, while the two main interactive learning resources were the Cookbooks and the Developer Console with its prompt generator.

For control over output on Claude 3-era models, pre-filling meant supplying text in the `content` field of an `assistant` message to guide the response. The `max_tokens` parameter addressed length by limiting how much output was produced.

Prompt chaining splits a complex task into smaller subtasks. Each subtask gets Claude's full attention, which improves accuracy and reduces errors and inconsistencies compared with handling the whole task at once.

When the need is measurement, quantity with automation wins: more test cases graded automatically are preferable to a smaller number graded by humans, even when the human grading is of high quality.